Step-by-step guidance for adding a Model Context Protocol (MCP) server to Claude Code was introduced on April 2, 2025, and deprecated on May 13, 2025. Version 0.2.32 brought it in, and version 0.2.108 deprecated the interface in favor of other MCP commands. The feature was called the interactive MCP setup wizard, and users started it by running `claude mcp add`.